One formatting helper can print a file's name and byte size whether the file came from a full listing or a single lookup, because the Claude Files API TypeScript SDK uses the same field names for both. Items from `client.files.list()` and the result of `client.files.retrieveMetadata()` each carry `filename` and `size_bytes`, the latter counted in bytes. This applies to SDK 0.119.0 or later, with no beta header, outside Amazon Bedrock and Google Vertex AI, where the API is unavailable.

```typescript
import Anthropic from "@anthropic-ai/sdk";

const client = new Anthropic();
const show = (f: { filename: string; size_bytes: number }) =>
  console.log(`${f.filename}: ${f.size_bytes} bytes`);

for await (const f of client.files.list()) show(f);
show(await client.files.retrieveMetadata("file_011CNha8iCJcU1wXNR6q4V8w"));
```